Before designing a screen that shows users what an advisor model recommended to a Claude Managed Agents (beta) agent, check which model the agent itself runs. If it is Claude Opus 5 or later, Claude Sonnet 5.5 or later, Claude Mythos 5.1 or 5.2, or Claude Fable 5.1 or 5.2, the screen will have no text to show, because those agents accept only redacted advisors, whose advice is hidden from clients. An agent on `claude-opus-4-8` or below can instead be paired with a plaintext advisor, for example `claude-opus-4-8`.